**I thought evaluating a Claude ticket classifier meant writing a whole new script. How much of the deployed code survives?**

Most of it. Anthropic's Python example turns the deployed `classify_support_request()` into an evaluation function with two changes. One is a comparison: the function also receives the actual intent, the known label from a test case, and checks it against the label Claude predicted. The other is returning the API call's token usage, so cost can be calculated from input and output tokens.

```python
def classify_support_request(ticket_contents, actual_intent):
    ...
    usage = message.usage
    ...
    correct = actual_intent.strip() == intent.strip()
    return summary, intent, correct, usage
```

The model settings and tag parsing stay as they were. A refusal is also handled differently: it counts as a wrong classification instead of raising an error.